The settings.json file is where Claude Code hooks are configured, and you do it by editing the file directly. A hook definition has three parts. First you pick an event, the lifecycle point at which the hook fires, such as PreToolUse or PostToolUse. Then you can set a matcher, which determines the tools the hook applies to; this part is optional. Finally you provide the command to run.